Message Batches handle a Linked billing refusal at the level of the single request. Linked billing is the beta Claude Platform OAuth feature that bills Claude API usage to a customer's own Claude organization, and it can't be used inside a batch. If one entry is marked for the customer, that entry is refused with an `errored` result and an `invalid_request_error`, and nobody pays for it. The other requests in the same batch run as usual.